**I've shipped several PayPal integrations, and my current one uses Braintree Fastlane. I assume Claude's PayPal plugin only handles core PayPal topics and skips anything Braintree?**

No, Braintree topics are on the list. The PayPal plugin in the Claude plugin marketplace includes a skill named paypal-routing, which routes PayPal developer questions, and its listed topics name Fastlane, Braintree Fastlane, braintree-web and accelerated guest checkout.

The same skill also lists PayPal payments, subscriptions, checkout, invoices, disputes, webhooks, BNPL, Venmo, and SDK v5 and v6. It is one of two skills in the plugin; the other, paypal-best-practices, supplies integration guidance, code examples and best practices.